**What accepting the EFS terms involves**

Acceptance of the Enterprise Frontier Safeguards (EFS, beta) terms on Claude Platform is a single act with a double reach: one set of terms applies to EFS and to Enterprise Data Controls. At this step the company confirms the program requirements and accepts. It can't withdraw the acceptance itself, so it should first learn what getting access changes for the organizations it has linked.